**Which activity shows that an agent session's thread was archived**

Archiving a thread inside an agent session produces its own record in the Claude Compliance API. That record holds the session's identifier in `session_id` (for example "session_01HX...") and the thread's identifier in `thread_id` (for example "thread_01HX..."), so both the thread and its parent session can be read from one entry. In the results of `GET /v1/compliance/activities`, the type value to look for is `platform_agent_session_thread_archived`.

```
GET /v1/compliance/activities?activity_types[]=platform_agent_session_thread_archived
```